**`max_tokens: 2048` as the first advisor cap to try**

`max_tokens: 2048` is Anthropic's recommended starting point for the advisor tool (`advisor_20260301`, beta in the Messages API), which lets an executor model consult a stronger advisor model. On a hard reasoning benchmark, this cap lowered mean advisor output roughly 7x compared with leaving it unset, with near-zero truncation and no detectable loss of quality. The setting does more than cut text off: the server passes the advisor its remaining-token budget, and the advisor shapes its response to fit. Validate the value on your own workload.